**Q: We moved our Claude Console admin scripts to `org:admin` tokens, assuming they do everything a key does. Now the script that pulls the Activity Feed is the holdout. Can a token read it?**

It can't. Of the two credentials for a Claude Console organization, only a Console Admin API key reads the Compliance API's Activity Feed, the feed of organization-wide activity events. A token with the `org:admin` scope doesn't have that access, even though it reaches the whole organization for other management work. Keep that one script on a Console Admin API key. Also make sure the key was created after the Compliance API was enabled, because an older key can't read the feed either.